**My MCP client is connected but never hears about changes. Aren't notifications pushed automatically to every connected client?**

They aren't. In Model Context Protocol (MCP) version 2026-07-28, change notifications are opt-in, so being connected is not enough. Your client has to open a long-lived notification stream by sending a `subscriptions/listen` request. That request's params include a `notifications` filter, which names the event types the client wants to receive.

To hear about changes to the server's tools, for instance, the filter is:

```json
"notifications": {
  "toolsListChanged": true
}
```

The server confirms with a `notifications/subscriptions/acknowledged` message, and later notifications arrive on that same stream. For tool list changes in particular, the server must also have declared `"listChanged": true` in its tools capability.